`build-report.mjs` is the first choice for building a Claude app eval report when it exists in the claude-api skill directory, and `build-report-lite.mjs` is used otherwise. Script paths are relative to the skill's base directory, while the flow path `.claude/hillclimb/<flow>/` is relative to the project, so the command spells out the base directory and avoids `cd`. `bun` can replace `node`.

```bash
R="<base directory>/shared/evals/report"
B="$R/build-report.mjs"; [ -f "$B" ] || B="$R/build-report-lite.mjs"
node "$B" .claude/hillclimb/<flow>/
```